Because of a wrist injury, a backend engineer avoids the mouse. He runs Claude Code in fullscreen mode, and whenever Claude's reply contained an error message worth selecting or a link worth opening, he had to reach for the trackpad.

Claude Code 2.1.348, released December 15, 2026, added two keys to fullscreen mode for selecting text and opening links:

- `Shift+Left`, pressed at an empty prompt, shows a cursor to select text from.
- `Ctrl+]` opens the link under that cursor.

To follow a link, he clears anything typed in the prompt, presses `Shift+Left` to show the cursor, brings it onto the link and presses `Ctrl+]`. The empty prompt is the condition for `Shift+Left` to show the cursor, and both keys were added for fullscreen mode.